**Corrections column: four fixes to last month's newsletter item on Claude Fable 5**

Readers wrote in about our short piece on Claude Fable 5, the legacy Fable model that the Claude API identifies as `claude-fable-5`. Four statements were wrong.

**We gave one price for all prompt cache reads.** The rate depends on the model. A cache read on Claude Fable 5 costs $1 per million tokens, which is 10% of its $10 base input price. Claude Fable 5.2 charges 2.5% of base input, and Claude Opus 5.6 charges 5%. Exact caching rates and batch discounts appear in the full price list at https://platform.claude.com/docs/en/about-claude/pricing.

**We sent readers to "Model IDs and versioning" for retirement information.** That page deals with another matter, namely how model IDs, aliases and pinned snapshots work. Lifecycle status and retirement commitments for each Claude model are on "Model deprecations". For Claude Fable 5, the status is "Active (legacy)" and retirement is not sooner than June 9, 2027.

**We described the system card as a Fable-only page on platform.claude.com.** Both parts were mistaken. The system card, which presents safety evaluations and deployment decisions, is shared by Claude Fable 5 and Claude Mythos 5. Anthropic hosts it on anthropic.com, at https://www.anthropic.com/claude-fable-5-mythos-5-system-card.

**We said the system prompt behind the Claude apps was unpublished.** It can be read by anyone. The Claude Platform release notes include the system prompt that Claude Fable 5 uses on claude.ai and the Claude apps, at https://platform.claude.com/docs/en/release-notes/system-prompts/overview#claude-fable-5.

One point from the piece stands: Claude Fable 5 is still available, and Anthropic suggests considering a move to Claude Fable 5.2.